The head of security at a media company is asked for a simple list: who uses Claude, what they discuss with it and what has happened in the account. He has only screenshots and a member export, and he also worries about agents acting outside their job.

Capsule Security connects to the Claude Compliance API and turns an organization's members, conversations and activity into an auditable AI inventory. Security and compliance teams get continuous visibility, data-leakage detection, rogue-agent detection and audit-ready governance over Claude usage.

Which data arrives depends on the product. Claude Enterprise exposes conversation content through the Compliance API, while Claude Platform exposes activity feed events only, without prompts or model responses. On Enterprise, the Primary Owner enables the API, an access key is created, and the Capsule Security setup guide explains the connection.